Two business units of a hardware-store chain have separate Anthropic organizations. The second unit tries to connect a Google Cloud bucket that the first has used, and the Claude Console's **Test setup** reports that another organization has used this bucket.

For customer-owned storage in Enterprise Frontier Safeguards (beta), the remedy is a fresh start, whether the message comes from **Test setup** or from the Admin API's activate request. Delete the storage destination, which is Anthropic's record of the bucket. Then repeat the steps that create and test the bucket, using a new bucket name and a new empty folder for the Terraform file. The bucket, key, and roles from the first apply stay where they are.

The same procedure handles a bucket name that is already taken. In that case, the first apply's key and roles remain in your project.